**Can I have Claude put a SQL query into a progress update so that users can copy it before the run finishes?**

Use a different channel for that. Progress updates are short status notes between tool calls, and the text you receive is a summary of Claude's note. When people need exact text partway through a task, such as code, give Claude a custom tool that sends a message. Claude calls that tool with the content, and your app shows it to the user.

You can still show updates as the status line for each step. On the Messages API, with a supported model such as `claude-opus-5-5`, set `thinking.display` to `"updates"` and send the `thinking-display-updates-2026-08-18` beta with each request, because the display setting is in beta.